**Is `stop_details` a reliable record of refusals in Claude Managed Agents?**

Only partly. With async tools (beta), refusals are reported solely on idle events. Nothing reports one while a script works, and if the agent reads a message first, no event reports it.

An `end_turn` idle event includes the refusal in `stop_details` only when the refusal gave a category or an explanation. A `requires_action` idle event includes it even with neither. Later idle events can repeat the same refusal until the next model request, so counting every one as new overstates the total. The field is `stopDetails` in Java and PHP and `StopDetails` in C# and Go.